A hobbyist who makes radio antennas has tried five designs of different lengths, with mixed reception. A sixth would cost him a weekend of cutting and soldering. He would prefer a prediction first, plus an inexpensive way to check whether the reasoning behind it holds.

The plugin "What If the Theorist Built This", by Lex from SigmaStudioz, includes one skill, named `what-if-the-theorist-built-this`. Its description gives Claude three steps. Claude finds the one rule behind a family of related results, here the five antennas. It predicts the new case from that rule before anything is built. It then aims the cheapest test at the rule.

For the hobbyist, this order puts the prediction about the sixth antenna ahead of the weekend's work, and the test targets the rule itself. The skill also covers giving a plain-verdict review when asked.